Repeated `tls handshake failed` lines from a Claude Enterprise MCP tunnel proxy, one per request, signal that Anthropic rejects the proxy's certificate. If you supply your own certificate, one possible cause is that it misses a requirement. The fix takes two steps: check the server certificate, and then renew it with a certificate that passes the check.